A software engineer weighing a job offer in another state wants a rough idea of how much state income tax he would pay after moving, and how that compares with where he lives now. The AdvisorWorld Reference Data plugin, available through the Claude marketplace, covers both questions with a condition attached. It can estimate U.S. state income tax only when the required inputs are substantiated, so he should not expect an estimate when those inputs lack support. It can also compare jurisdictions, which lets him set his current state beside the new one. If he wonders how current or complete the figures are, the plugin can inspect dataset versions and coverage. What comes back is reference information, not tax or legal advice.